A documentation-site generator defines an outcome for its agent and waits for the work to be evaluated against it. The agent appears finished with the writing, but the evaluation hasn't begun. A link-checking script that the agent launched is still going.

That script explains the delay. The session is a Claude Managed Agents session created with `async_tools={"type": "enabled"}`, which lets the agent keep working while tool calls run. In such a session, an outcome evaluation waits until no script is open or until a stop ends the turn.

The developer should expect the evaluation once the link checker, and any other open script, has ended, and should allow for that time in the build pipeline. Runtime accrues during the wait as long as the session is `running`, including while the agent only waits for the script.